**Q: A teammate says she switched a plugin off for herself last week, and I'm curious whether that leaves a trace. Where would I look in the Compliance API?**

Look for a `claude_plugin_disabled` activity in GET `/v1/compliance/activities`. It records a user disabling a plugin for their own account. Its counterpart, `claude_plugin_enabled`, records a user enabling a plugin for their own account.

```
GET /v1/compliance/activities?activity_types[]=claude_plugin_disabled
```

Both activities can carry `plugin_id` and `plugin_name` for the plugin involved, plus `marketplace_id`, which identifies the marketplace the plugin was installed from. All three fields are optional and nullable, so a record may omit them or set them to null. The `actor` field is where to check whether the activity is hers.